**`/login` stuck at "Waiting for authentication…"**

The `/login` command in Claude Code opens a browser for sign-in. If the terminal then stays at "Waiting for authentication…" and never finishes, the localhost callback is usually blocked. This is common over remote SSH, in devcontainers, and behind a strict firewall. Use the manual flow instead:

1. Copy the URL printed in the terminal.
2. Complete the login in any browser.
3. Paste the returned code back into the terminal.